Two base rates cover the six Claude Fable and Mythos models. Paying $10 for input and $50 for output per million tokens corresponds to the 5 and 5.1 versions of both names. The cheaper rate, $8 and $40, corresponds to Claude Fable 5.2 and Claude Mythos 5.2. Access is a separate matter for Mythos: only organizations verified through an Anthropic verification program, such as the Cyber Verification Program, can use Claude Mythos 5, 5.1 or 5.2, and the route is an application to whichever program covers the use case.